Five tools cover searching Synapse scientific data and reading its metadata from Claude. One has search in its name, `search_synapse`. The remaining four share a prefix and are named `get_entity`, `get_entity_annotations`, `get_entity_provenance` and `get_entity_children`. Together they make up the tool list of Synapse.org, a plugin offered through the Claude marketplace.